Higher productivity for engineers and lesson creators, with no compromise on safety and quality, is how one founder characterized Claude's contribution to his tutoring company. He paired that claim with a firm statement about young users: "We take no risks with children, or their data and privacy." Both remarks, quoted in an Anthropic case study, are from Tim Novikoff of Super Teacher, the AI tutoring platform for elementary schools.